**The outputs of a nonconformance write-up**

A run of the `ncr-writeup` skill, part of the Claude for Manufacturing plugin, centres on the nonconformance report (NCR). The report covers identification, the requirement cited, the condition found with its measurements, the affected quantity with its reasoning, and the disposition-pending flag. It is written in the plant's or the customer's controlled template, which the `onboarding` skill captured earlier. The house style is never applied to a controlled document, since an NCR has a contractual shape and restyling would make it wrong.

Several other outputs accompany it. The containment plan gives actions by location, ordered by urgency, with owners left blank. The recurrence finding names prior related records and says whether the previous fix held. An escape notification draft, addressed to an affected customer, appears when applicable. The structured NCR has exactly the shape that the `root-cause-capa` skill consumes, with no transformation between them. The register row appears in the reply's summary table on every run, stored or not, and the Quality Register, the site's list of NCRs, is updated in place.

Delivery follows fixed rules. Documents are printed in full in the reply, because one left only on disk has not been seen or checked. An additional Word or Excel copy is acceptable, but `.txt` is not. A record meant for another skill is saved and summarised instead of pasted as raw YAML, and Claude asks for an approver's name instead of taking it from the account.

Layout depends on the **Report depth** line in the `## Plant context` block, which is `summary-first` or `full` and counts as `full` when absent. With `summary-first`, a short summary of what was found, what it affects and what happens next sits above the full document, and every required field remains below it.